Ngozi wrote a server that gives her sales team's AI application access to the company calendar. Colleagues get uneven results, so she keeps a shared note titled "paste this text and change the dates" with her best wording for summarizing meetings.

The Model Context Protocol (MCP) lets her ship that wording with the server as a prompt. MCP prompts are reusable, structured templates that define the expected inputs and interaction patterns. Server authors use them to provide parameterized prompts for a domain or to showcase how the server is best used, and Ngozi's note serves both purposes.

She turns the note into a "Summarize my meetings" prompt in which the dates become arguments. A client discovers it with `prompts/list` and retrieves its messages with `prompts/get`. Prompts are user-controlled, so a colleague invokes this one explicitly and fills in the arguments.